A bedtime-story app tunes how adventurous Claude's wording is. Some calls pass the settings directly, while others read them from a dictionary of presets. When the developer prepares to move the `anthropic` Python SDK from 0.x to 1.x, both styles need attention.

Version 1.x removed the sampling parameters `temperature`, `top_p` and `top_k`. They can appear as keyword arguments or as quoted dict keys, so a search for only `temperature=` misses the presets. Searching for the bare names catches both forms:

```bash
rg -n -F "temperature" src/
rg -n -F "top_p" src/
rg -n -F "top_k" src/
```

Only hits that feed Anthropic SDK calls count. A preset dictionary whose values end up in a Claude request is affected. A `temperature` variable for the nursery thermostat, which never reaches the SDK, stays as it is.